After turning up a setting in a fitness coaching app, a developer sees token usage climb while the tips on screen look about as long as before. She suspects a logging bug. The setting is effort, which controls how many tokens Claude spends on a response in the Claude API, and Anthropic observed the same pattern in a test.

In three runs per level on Claude Opus 5.5, thinking tokens carried the difference between effort levels. The visible reply stayed at about 400–480 tokens from `low` through `max`, because the prompt set its length by asking for under 200 words. Thinking went from 14–16 tokens at `low` to 2,958–6,427 at `max`.

To check her own app, she can log `response.usage.output_tokens_details.thinking_tokens` next to `response.usage.output_tokens` in the Python SDK and see which part is growing.